**Q: I have a big pile of custom tools. Can I stop some of them from being loaded up front in the Claude beta Messages API?**

Yes. Set `defer_loading: true` on a custom tool and it is left out of the initial system prompt. The tool is loaded only when tool search returns it through a `tool_reference`.

A `tool_reference` is a block (`BetaToolReferenceBlock`) that points to a tool by name. It has `type: "tool_reference"` and a `tool_name` string of 1 to 256 characters:

```json
{"type": "tool_reference", "tool_name": "get_weather"}
```

Because that reference is the only way a deferred tool gets loaded, deferring depends on tool search finding and returning the tool.